**Q: What does `/cim` do in Anthropic's Investment Banking Plugin, and what does CIM even stand for?**

CIM stands for Confidential Information Memorandum. In the Investment Banking Plugin from the anthropics/financial-services repository, `/cim [company]` drafts one for the company you name:

```
/cim Target
```

The result is a full CIM document with four components: an executive summary, a business overview, financial analysis, and market positioning.

Treat what comes back as a draft. The repository states that nothing in it is investment, legal, tax, or accounting advice, that every output is staged for human sign-off, and that you are responsible for verifying outputs.